**`base64` and `url` are alternatives**

`base64` and `url` are two image source types in the Claude Messages API that can supply the same picture. The first embeds encoded data in the request, and the second gives a web address. Anthropic's vision example makes two separate requests with one image in order to show both types. Your own code should pick one and send only that request.